The technology lead at a small advisory firm is asked which system will supply the basic household details in meeting prep documents. She needs the answer so that she knows which records the advisors should keep current.

The Miller demo in Anthropic's Claude for Financial Advisors plugin, a fictional sample of what the `/pre-meeting` skill produces, says that on a real client the Client Snapshot section is pulled from the advisor's CRM, the client relationship system: Redtail, Wealthbox or Salesforce.

The sample also shows which details appear. It lists the household members (Jordan, 61, and Casey, 58, married), their tenure as clients since 2016, and assets under management (AUM) of $2.41M across 4 accounts, each with its balance. It gives the risk profile as Moderate with a 60/35/5 target and an upcoming date, Jordan turning 62 in March.